**Q: Our shop keeps its books in QuickBooks Online and gets most leads from Thumbtack. I believe the Zapier for Home Services plugin for Claude connects to both. Correct?**

Yes, both appear in the plugin's Claude marketplace listing. Zapier for Home Services centers on Jobber, Housecall Pro and ServiceTitan, and the listing says it also works through Zapier with five more tools: JobNimbus, ServiceM8, Workiz, CompanyCam and QuickBooks Online. For incoming leads it names five sources: Yelp, Angi, Thumbtack, CallRail and Facebook Lead Ads. QuickBooks Online belongs to the first of those groups and Thumbtack to the second.